**`/fork`, `--fork-session` and `--allow-account-switch`**

`/fork`, `--fork-session` and `--allow-account-switch` are the ways past a stop that Claude Code 2.1.348 introduced on December 15, 2026. VS Code and `claude -p` began halting before a chat from a Claude plan continued on a Console API key. In VS Code, `/fork` let the user go on. With `claude -p`, either of the two flags did so: `--fork-session` or `--allow-account-switch`.